**Counting is free, so is it left out of the data-handling programs?**

*I assumed zero data retention and HIPAA on Claude Platform only cover paid message generation. Token counting costs nothing, so it's probably excluded from both, right?*

No, it is eligible for both. Token counting, which returns an estimate of a message's input tokens before you send it to Claude, runs on the `/v1/messages/count_tokens` endpoint. That endpoint is eligible for zero data retention (ZDR) and also eligible for HIPAA readiness.

The two statuses are not worded identically. ZDR eligibility for token counting carries a condition: restrictions apply to Covered Models. The HIPAA status is simply eligible. You are right about the price, though: token counting is free to use, subject to requests-per-minute limits set by your usage tier.